**Say the first screening round of a Claude latency sweep only fits part of my grid. What gets deferred?**

Defer the configurations with the highest measured cost and seconds per task. A configuration here is one combination of model, effort level and thinking setting, and the screening round is the quick first pass over a subset of your eval's tasks.

Two constraints apply. The ranking uses what you measured on your own tasks and never list price, so a model isn't set back because of its figure on the Pricing page. And each Claude model keeps a place in the pass at its default settings, which means you may put off some of a model's variants but no model is left out whole.